**We have Claude Enterprise for staff and Claude Platform for our app. I figured the encryption key gets set per workspace in both. Right?**

Only on Claude Platform. There, a customer-managed encryption key (CMEK), meaning a key that lives in your own key management service, is attached to a workspace. On Claude Enterprise, you add the key to the organization instead. The rest is common to both products: the key protects data written after it takes effect, and the step is permanent, because the key can't be removed or replaced afterward. On Claude Platform, attaching also locks the workspace's data retention setting, so check that setting before you attach.